Say a tool call fails halfway through a job and the Claude Fable 5.2 agent reports the error and quits. The instruction that counters this has the model find the cause, then retry after a wait, correct the request, or try another tool or source; timeouts, locked files and empty results get the same treatment. It also keeps the model working on parts that need no reply from the user, for as long as requested work is owed. Risky or destructive actions still require confirmation, and the text should say so. Developers add all of this to the system prompt under the heading "Finishing work".